Under the `search-discovery` skill in Anthropic's `anthropics/commerce-agents` repository, the shopping agent searches by default. A budget, a size or a recipient that the agent was not given is a detail that narrows the shortlist, so the agent asks about it in the text of its reply. Asking first is reserved for cases where the search cannot be run without the missing fact, such as a stay with no dates. In that case the agent asks only that one question.